Real estate agent Yuki added a billing plugin to Claude for her GoHighLevel account. Now she wants to update a contact's details, which has nothing to do with invoices, and she is curious what else the plugin can reach.

The plugin, MakeBox's Invoices & Payments for GoHighLevel, includes a skill called more-gohighlevel-tools for requests outside billing. It reads or changes any part of GoHighLevel other than invoices and payments, and it shows everything MakeBox can do there. Its description says to use it when no other installed skill fits. Yuki's contact update doesn't match send-invoice, record-payment or the plugin's other invoice and payment skills, so more-gohighlevel-tools is the skill for it. She can also ask it to show what MakeBox can do in GoHighLevel, which the listing puts at more than 700 actions.